**What to search for when monitoring environment key age**

To catch an aging environment key from logs alone, watch the output of the self-hosted Claude Managed Agents server on Kubernetes. During a key's final 30 days, every request that uses the key makes the server record a warning. The start of that warning is known, which makes it suitable for a log search or an alert rule: it begins `environment key is within 30 days of expiry`. A match tells you that the key behind that request has entered its last 30 days.